**1.5 MB, one request, no tools**

A plugin with at most 1.5 MB of text is reviewed in a single request to Claude that contains the policy prompt and every file. No tools are attached, so the reviewing model is confined to that request: the runner, command execution and the network are all out of its reach. Some files get special handling, with images, fonts and documents appearing by listing only and zip archives up to 4 KB rendered as hex. This review step is implemented in `scripts/review.py`, part of the scan-plugins action in anthropics/claude-plugins-community.